Claude for Teams or Enterprise handles Claude Code spend with its own set of tools. The spend report in org analytics is where you see spend, and spend limits in admin settings are how you cap it. For per-user reporting there is the spend report CSV. Enterprise organizations have a further option for per-user numbers, the Enterprise Analytics API.